**Which surfaces attribute usage to plugins**

Only three surfaces attribute activity to plugins in the Claude API's beta organization analytics: Claude Code, Cowork, and Chat and Cowork unified (Cowork's features inside claude.ai chat). They are written `claude_code`, `cowork` and `chat_cowork_unified`. Filtering on `chat_cowork_unified` works only where that unified experience is available. When filtering or grouping `GET /v1/organizations/analytics/plugins` by surface, these are the sole values of the dimension named `product`:

```
filter[]=product:cowork
```